**Q: What does an MCP tool response with an array result actually look like on the wire?**

A: It has a `content` array plus a `structuredContent` field that is a bare array, with no wrapper object. Here is the `list_users` response from Model Context Protocol (MCP) proposal SEP-2106 (created 2026-01-06, Final):

```json
{
  "content": [
    {
      "type": "text",
      "text": "Found 2 users: Alice (u1, alice@example.com) and Bob (u2, bob@example.com)."
    }
  ],
  "structuredContent": [
    { "id": "u1", "name": "Alice", "email": "alice@example.com" },
    { "id": "u2", "name": "Bob", "email": "bob@example.com" }
  ]
}
```

The text block in this example is a readable summary. To stay interoperable with pre-SEP clients, which may reject non-object values, a server using array or primitive `structuredContent` MUST also emit a `TextContent` block containing the serialized JSON.